Getting an agent's results out of a Claude Managed Agents (beta) sandbox goes through the Files API, which lists files scoped to a session and lets a developer download them. An agent's file joins that list when it is written to `/mnt/session/outputs/`. It appears shortly after writing finishes, sometimes a few seconds after the session goes idle, so a missing output calls for listing again after a short delay. In Python, with the beta header that `scope_id` filtering requires:

```python
files = client.beta.files.list(
    scope_id="sesn_abc123",
    betas=["managed-agents-2026-04-01"],
)
for file in files:
    print(file.id, file.filename)
```